`tunnel-client` is stopped first, and the containers are removed after it, when a Docker Compose install leaves a Claude Enterprise MCP tunnel. Run this in the install's deployment directory:

```bash
docker compose stop tunnel-client && docker compose down
```

Also take any daily renewal of this install off the host's schedule. When `docker compose ls -a` lists other projects from the same directory, repeat the command for each, adding `-p <name>` after both uses of `docker compose`.